**Can I set up web search centrally in Claude Desktop with Brave, Tavily or Exa? What if my provider is none of those?**

Both cases are covered by managed web search. In Claude Desktop v1.15962.0 (2026-06-25), the `server` enum of the MDM key `managedMcpServers` gained the value `"websearch"`. An entry's `provider` is `brave`, `tavily`, `exa` or `custom`, and `headers` maps header names to string values. The `customUrl` field applies only when `provider` is `custom`.

In JSON (local-file or bootstrap remote configuration), the entry goes in `mcp.managedServers`. Here is one for a custom provider, with placeholders to fill in:

```json
{
  "mcp": {
    "managedServers": [
      {
        "name": "Web search",
        "server": "websearch",
        "provider": "custom",
        "headers": { "<header-name>": "<string>" },
        "customUrl": "<string>"
      }
    ]
  }
}
```

For Brave, Tavily or Exa, change `provider` and omit `customUrl`.